Changing or fixing a custom widget in Claude for iOS (beta on Pro, Max, and Ultra plans) is done by asking Claude. One place to ask is the chat where the widget was made, with a message like "Set the goal to 10." Another is Artifacts: open the widget and type the change in the box at the bottom, which starts a new chat. A widget that fails to load may offer "Fix with Claude."